The Foundation tier for input sanitization in Anthropic's guide "Zero Trust for AI agents" is basic input validation and length limits. Foundation is the first of the guide's three capability tiers and represents minimum viable security for smaller deployments or initial implementations. At this level, an organization validates input formats against expected schemas, enforces maximum lengths, and rejects inputs that are obviously malformed.